# Two keys on a self-hosted Claude Managed Agents server

Running your own workers, the processes that execute an agent's tools, involves two credentials that must be handled differently.

| | Server API key | Environment key |
| --- | --- | --- |
| Variable | `ANTHROPIC_API_KEY` | `ANTHROPIC_ENVIRONMENT_KEY` |
| Use | Client calls, and creating environments with the admin CLI | Worker settings for one environment |
| Handling | Keep off machines that run workers | Shown once; store in a secret manager |

## Where the environment key comes from

The admin CLI `cma-server-admin` creates an environment and its key. The Claude Console isn't used for this. The CLI sits at the top of the release archive, so run it from there and pipe in the server API key:

```bash
echo "$ANTHROPIC_API_KEY" | ./cma-server-admin bootstrap \
  -base-url http://127.0.0.1:8400 -name my-env -key-file -
```

That `-base-url` fits workers on the machine running the quickstart stack. Workers elsewhere use the `https` address of the TLS proxy in front of the server, and the CLI itself must be able to reach whichever address you pass.

## What to record

The output has export lines for `ANTHROPIC_BASE_URL`, `ANTHROPIC_ENVIRONMENT_ID` (`env_...`) and `ANTHROPIC_ENVIRONMENT_KEY` (`sk-ant-oat01-...`), a worker start command, and the key's ID (`etok_...`) and expiry. Save the key, its ID and its expiry in your secret manager, because the key isn't displayed again. It stops working after 365 days and must be replaced before then.

## Why the server API key stays away from workers

A worker started with `ant beta:worker poll` gives the agent an unrestricted shell that runs as you and reaches anything you can. On the quickstart machine, that includes the keys in `.env`. Put workers in a container or VM that holds nothing you need to protect, and prefer a disposable machine for local experiments.